Two Haiku models given the same 79 agent tasks thought at very different rates in Anthropic's October 2026 test: Claude Haiku 5.5 (at `medium` effort) in 59% of its requests, Claude Haiku 4.5 in 22%. Anthropic had sent neither model a thinking setting. With that choice left open, thinking was governed by Claude Managed Agents, which keeps its own thinking settings for each model and applies them when none is supplied.